**Which plans get computer use in the Claude Code CLI? And how do I see what I'm on?**

Pro, Max and Ultra include it, and Team and Enterprise have it in public beta. To confirm your subscription, run this inside a Claude Code session:

```text
/status
```

If your plan doesn't include computer use, the built-in `computer-use` MCP server, which lets Claude open apps and control your screen, won't be listed in `/mcp`. A qualifying plan is only one of the conditions. You also need macOS 14 or later, claude.ai authentication and an interactive session. Team and Enterprise add two more: Claude Code v2.1.336 or later, and an Owner who has turned on computer use for the organization.